**Q: I work in sales and can't write code. Small customer requests I post in Slack seem to vanish. Does Claude Tag offer anything for someone like me?**

Yes. Claude Tag lets a team mention @Claude in a Slack channel and assign it tasks together. "The Claude Tag guide for startups" (Michael Segner and Jacqueline Wibowo, November 13, 2026) describes a use case called "Thread to PR". Anyone, technical or not, raises an idea in a thread, and product, engineering and GTM (go-to-market) give live feedback in the same place. Claude then turns the thread into a draft pull request (PR) that reflects everyone's input. According to the guide, such requests otherwise often get overlooked in Slack, or reach Linear or Jira and are prioritized against hundreds of other tickets.